**The switch turn alone can mislead**

A test that inspects only the request where the model changed can pass while a history edit goes unnoticed. On the Claude API, a downgrade from Claude Fable 5.1 to an older model that cannot read its thinking blocks drops those blocks before they are compared with the earlier conversation. The edit is masked for that single request and shows up when Fable 5.1 answers again. Finding such failures of the preserved-thinking prefix check requires a scan and measurement of all turns in any conversation that spans several models.